The admin screen for a bowling league's app has a "reset" button beside an optional value that was saved earlier through the Claude API. Pressing it sets the Rust variable to `None`, the request omits the field, and nothing gets erased.

Leaving a field out and sending `null` are separate actions in Anthropic's Rust SDK (in beta). For a nullable field's setter, the developer imports `anthropic::OptionExt` and picks between two methods on the `Option`:

```rust
use anthropic::OptionExt;
// value.or_null()  -> None sends null
// value.or_unset() -> None leaves the field out
```

The reset button suits `.or_null()`, because an explicit `null` often clears a stored value. That effect is also the risk. On the app's other inputs, where `None` only means the admin typed nothing, `.or_null()` could wipe something worth keeping, so those should use `.or_unset()`.